A data engineer exports an agent's saved notes into a reporting table each night. After he changed his list request so that the text of each item would come back too, his pages became short, and he suspects a bug in his script.

The short pages are expected behavior in the Claude API's beta memory store endpoints. The optional `view` query parameter controls whether each `memory` or `memory_version` in a response includes its `content`. List operations default to `basic`. When `view` is set to `full`, a list operation returns at most 20 items per page.

His export therefore has to expect pages of 20 items or fewer whenever it lists with `full`. If he needs the text of only one version, the Retrieve a Memory Version endpoint already defaults to `full`.